**HIPAA status of the Message Batches API**

*Quick one: I'm writing an internal reference table of Claude features. What goes in the HIPAA column for batch processing?*

Put "Not eligible." The Message Batches API, which handles asynchronous bulk processing of Claude Messages requests at `/v1/messages/batches`, is not HIPAA eligible.

If your table also has a column for zero data retention (ZDR), batch processing is "Not eligible" there too. For the ZDR entry, the explanation is that asynchronous processing requires storage, with data retained for up to 29 days after batch creation. List `/v1/messages/batches` as the applicable endpoint for both entries so readers can see which calls the status refers to.